When `require-tests-run`, an example rule in Anthropic's hookify plugin, triggers, it shows a message that opens with a bold heading, asks for tests to be run before stopping so that the changes are verified to work correctly, and lists three test commands. The message begins like this:

```markdown
**Tests not detected in transcript!**

Before stopping, please run tests to verify your changes work correctly.

Look for test commands like:
- `npm test`
- `pytest`
- `cargo test`
```

A note about when to enable the rule follows the list.